**Worked example: a file-reading loop on Claude Fable 5.1 with the Python SDK**

This loop answers the request "Summarize pyproject.toml and README.md." It assumes `client = anthropic.Anthropic()`, a `tools` list defining `read_file` with a `path` input, a `FILES` dictionary mapping names to contents, and `messages` holding that request. `BATCH_NUDGE` is a sentence asking the model to request all independent items in one response.

```python
while True:
    response = client.beta.messages.create(
        model="claude-fable-5-1",
        max_tokens=16000,
        betas=["mid-conversation-system-clear-at-2026-08-21"],
        tools=tools,
        messages=messages,
    )
    messages.append({"role": "assistant", "content": response.content})
    if response.stop_reason != "tool_use":
        break
    tool_results = []
    for block in response.content:
        if block.type == "tool_use":
            path = block.input.get("path")
            if path in FILES:
                tool_results.append({
                    "type": "tool_result",
                    "tool_use_id": block.id,
                    "content": FILES[path],
                })
            else:
                tool_results.append({
                    "type": "tool_result",
                    "tool_use_id": block.id,
                    "content": f"File not found: {path}",
                    "is_error": True,
                })
    messages.append({"role": "user", "content": tool_results})
    messages.append(
        {"role": "system", "content": BATCH_NUDGE, "clear_at": "next_user_message"}
    )
```

The request uses `client.beta.messages.create` because the final entry is a turn-scoped system message, a beta feature whose older copies the API clears when a later user message arrives.

Each pass stores `response.content` unmodified, so thinking blocks stay in the history. Any `stop_reason` other than `"tool_use"` ends the loop.

When tools are requested, every `tool_use` block gets a matching `tool_result` whose `tool_use_id` is the block's `id`. Suppose the model asks for both files in one response: the two results travel back in a single user message. If a path is missing, the result still goes back, with the error text as `content` and `"is_error": True`. That user turn contains nothing but results, and the new reminder comes after it as a separate system entry.